**Q: My Claude Code MessageDisplay hook logs `message_id`, and I assumed I could look that value up in the session transcript. Nothing ever matches. Is something broken?**

Nothing is broken, because those are two different identifiers. MessageDisplay is the Claude Code hook event that runs as assistant text streams to the screen, and the `message_id` in its input is a UUID for the assistant message being displayed. It is not the API's `msg_…` id, so it can't be correlated with the message ids in the transcript.

The field is useful for grouping. A long message reaches the hook in several batches of lines, and `message_id` stays the same across every batch of that message, so calls that share the value belong to one message.